**Viewing multiple `query()` calls as one timeline**

An application may call the Claude Agent SDK's `query()` several times within one session, and you may want to read those calls together in your tracing backend. A filter on the session identifier does this, and spans in the beta tracing feature expose it by default as `session.id`. Should that attribute be absent, check whether `OTEL_METRICS_INCLUDE_SESSION_ID` has a falsy value, which makes Claude Code omit it. From Claude Code v2.1.300 onward, the ID remains available on the main session's spans regardless, under `gen_ai.conversation.id`.